**Q: Hi all! I'm prototyping a service whose clients expect an envelope like status / data / errors / metadata. Can Claude write that envelope itself, and what is the capability called?**

It's called structured outputs, and this is a case it is meant for: Claude's answer has to have the format of an API response. You describe the envelope as a JSON schema, include the schema in your request, and Claude generates an API-ready response body in JSON that matches it. For your prototype, the schema would declare the four fields `status`, `data`, `errors`, and `metadata`, and the prompt would describe the situation, for instance a request rejected for an invalid email. Structured outputs are stable on the Claude API, and `claude-opus-5-6` is one of the supported models.